**My browser agent misses buttons whenever a banner loads late and pushes the page down. Is there something sturdier than pixel clicks?**

Element references are sturdier. Claude's browser use tool (`browser_toolset_20260801`) can target an element by a tag like `ref_4` from `read_page` or `find` output, in place of `x` and `y`. On pages with a usable accessibility tree, prefer these: a reference survives the layout shifts and reflows that break pixel coordinates, and it also reaches controls that are awkward to click with a pointer.

Claude uses both styles and moves between them according to what the page exposes. You influence the choice in two ways, through your prompt and through what your executor returns. A reference does expire once its tab navigates or the DOM changes materially.